**`tokenMiddleware`: auto-refresh for Zoom user tokens**

`tokenMiddleware` is the example middleware that the token-lifecycle guide in the OAuth skill of the partner-built Zoom plugin (GitHub repository anthropics/knowledge-work-plugins) recommends for Zoom's User OAuth and Device Flow. It loads the user's `access_token`, `refresh_token` and `token_expiry` from the database and refreshes when fewer than 5 minutes (300000 ms) remain. It then sets `req.zoomToken` to the valid access token and calls `next()`. The refresh request inside the `if` block is left out of this excerpt.

```javascript
const tokenMiddleware = async (req, res, next) => {
  const userId = req.session.userId;
  let { access_token, refresh_token, token_expiry } = await getUserTokens(userId);
  const now = Date.now();
  const expiresIn = token_expiry - now;
  if (expiresIn < 300000) { // Less than 5 minutes remaining
    // Refresh the token
  }
  req.zoomToken = access_token;
  next();
};
```